**How to ask Claude a question about a chart, using the Python SDK**

Anthropic's Claude Cookbook recipe "Working with charts, graphs, and slide decks" (published March 3, 2024) recommends handing charts to Claude through its vision capabilities and PDF support. In practice, you send a PDF containing the chart along with a written question. These steps use the Anthropic Python SDK and the Messages API.

**1. Install the SDK and create a client.** Run `pip install anthropic`, then:

```python
import base64
from anthropic import Anthropic

client = Anthropic()
```

**2. Encode the PDF.** Open the file in binary mode (`"rb"`) and convert it to base64, a text representation of binary data. The final `.decode("utf-8")` turns the encoded bytes into a string.

```python
with open("file.pdf", "rb") as pdf_file:
    base64_string = base64.b64encode(pdf_file.read()).decode("utf-8")
```

**3. Build the user message.** Its `content` is a list of blocks. A `document` block carries the PDF, and a `text` block after it carries the question.

```python
messages = [
    {
        "role": "user",
        "content": [
            {
                "type": "document",
                "source": {
                    "type": "base64",
                    "media_type": "application/pdf",
                    "data": base64_string,
                },
            },
            {"type": "text", "text": "What's in this document? Answer in a single sentence."},
        ],
    }
]
```

**4. Call the model.** The recipe uses `claude-sonnet-5-5` with `max_tokens` set to 8192.

```python
response = client.messages.create(
    model="claude-sonnet-5-5", max_tokens=8192, messages=messages
)
```

**5. Print the answer.** The response's `content` is also a list of blocks, so keep those whose type is `text` and concatenate them.

```python
print("".join(block.text for block in response.content if block.type == "text"))
```

Given a page from Carvana's 2021 annual report, the recipe's version of this request returned one sentence naming the page's four charted metrics: retail units sold, total revenue, total markets at year end, and car vending machines.